After carefully choosing which connectors his staff could use, the technology coordinator at a community health-education nonprofit assumed the job was finished. Then a colleague mentioned adding an extension in the Claude Desktop app that he had never reviewed.

For Claude Team and Enterprise organizations, desktop extensions in the Claude Desktop app are open by default. They stay open until the organization turns on the allowlist. His colleague's extension is therefore the expected result of the default setting. If the coordinator wants desktop extensions limited to an approved set, the step to take is turning on the allowlist for desktop extensions, alongside the choices about which connectors are available and what each may do.